The `Filename()` and `Name()` methods determine the file name that the Anthropic Go SDK attaches to a file upload. Upload parameters are typed as `io.Reader`, and if the reader has neither method, the name in the multipart form part is empty. A file returned by `os.Open()` has `Name()`, and the SDK sends the part of its path after the last `/`. Opening `/path/to/file.json` and passing that file directly therefore yields the name `file.json`.